**What an MCP server does with a draft or unknown version**

Suppose a client sends a Model Context Protocol (MCP) request marked with a draft version that the server recognizes but has decided not to support. The server treats it exactly as it would a version it has never heard of: it must reply with a JSON-RPC error, and over HTTP that reply must carry status `400 Bad Request`. Experimental versions the server declines fall under the same handling. This requirement is the unsupported protocol version rule of SEP-2575 (created 2025-06-18), a Final proposal whose text excludes protocol changes made after finalization, so check the current specification too.